**Q: We have an older UI5 app written in plain JavaScript and would like to move it to TypeScript. I heard there's a Claude plugin for that, but someone told me it only covers SAPUI5 and not OpenUI5. Is that right?**

No, it covers both. The plugin is called UI5 TypeScript Conversion, and its listing in the Claude plugin marketplace describes it as a "SAPUI5 / OpenUI5 plugin for coding agents." Its stated job is the one you have in mind: it converts JavaScript-based UI5 projects to TypeScript. The listing also calls it a SAPUI5 / OpenUI5 plugin for Claude, so Claude is a coding agent it is meant to work with. You can find UI5 TypeScript Conversion at claude.com/marketplace/plugins/ui5-typescript-conversion, where the page includes a link for viewing the plugin's source.